Already have a commerce agent? The Claude Code plugin from the open-source Claude for commerce blueprint has two commands for that situation. If you want the agent mapped, measured against the blueprint's reference, and converted only in the parts you select, use `/review-commerce-agent`. If the goal is to give the agent a single additional flow, the matching command is `/add-commerce-flow`, which copies the flow's skill, wires its tools, and writes its first eval cases.